Rather than keep maintaining its own agent loop, a tax-preparation software team wants hosted agents that work through a client's paperwork in persistent sessions. The team's Claude API organization has zero data retention (ZDR), and an engineer checks whether the move stays inside it.

The product in question is Claude Managed Agents (`/v1/agents`, `/v1/sessions`, `/v1/environments`). It is not eligible for ZDR, with one exception: self-hosted Managed Agents under Legacy ZDR. It is not eligible for HIPAA readiness at all. These ratings apply to every Managed Agents sub-feature.

Sessions are stateful resources, and their transcripts persist until the developer deletes them. A team on Legacy ZDR can use the self-hosted form to remain eligible. Otherwise it should plan to delete transcripts itself when they are no longer needed.